**Q: Do I have to download the earnings release and transcript myself and upload them to Claude Cowork?**

Not if you enable the S&P Global connector. With it on, Claude can pull a company's earnings release and its earnings call transcript directly in Claude Cowork, and a line in your prompt such as "Pull the earnings release and call transcript from S&P" asks for both.

Enabling that connector is part of the required setup for updating a financial model after earnings, so do it before you start the session. The connector supplies the earnings data. Your own model comes from the folder you attach in Cowork, and Claude checks the model against the release and transcript.